An existing user profile, the record identifying an end customer to Anthropic, is kept and marked as eligible when that customer joins Enterprise Frontier Safeguards (EFS) on Amazon Bedrock; the platform doesn't create another. The profile shouldn't change. Where a different one is needed anyway, the platform repeats onboarding with a new profile and a new project, because a linked project can't move to another profile. Such a change should happen no more than once in any 30-day period.